**Leadership wants to know where to spend measurement effort on our Claude API preserved-thinking breaks. Which ones deserve it?**

Spend it on Tiers 3 and 4. Preserved thinking, on models such as Claude Fable 5.2, Opus 5.5+ and Claude Haiku 5.5, ties each `thinking` block to the system prompt, tools and messages before it, so editing those invalidates later reasoning. The causes sort into five tiers and two cost classes.

Tier 0 (fine, not an edit), Tier 1 (accidental) and Tier 2 (fixable) are one-time fixes: apply them once and the harness stops breaking. Tier 3 (recurring, such as rolling truncation) and Tier 4 (stop, such as pruning old tool results to save cost) charge you again on every conversation that reaches them. That repeated cost is the reason to measure those two before deciding.